**Access between chats and tasks in Claude Desktop on 3P**

Access between chats and tasks is the ability of Claude, in Claude Desktop on third-party (3P), to read the user's other chats and tasks on the device. Claude doesn't ask first. Whatever it reads joins the current conversation, and that conversation goes to the organization's inference provider. Two mechanisms provide the access: a search and a list of tasks. Code sessions are out of reach for both. Versions before Claude Desktop 19.56994.0 offer only the list of tasks.